**Q: I'm a newer agent, and honestly I never know which of my leads are serious. Can Claude help me spot the ones who look ready to move if I use BoldTrail?**

It can, through the BoldTrail plugin for Claude, which shows who is showing buying or selling intent. The plugin's listing names these signals: hot leads, new registrations, property views, questions, and showing or valuation requests. You can ask in plain language, for example who has requested a showing or a valuation, and then open that contact's full profile and timeline. The results draw only on the contacts and records associated with your BoldTrail account and role.